Thinking blocks carry a model's reasoning from turn to turn, and between Claude Fable 5.1 and Claude Fable 5.2 they travel one way. A conversation that moves up to Claude Fable 5.2 keeps its reasoning. One that moves back loses whatever reasoning Claude Fable 5.2 added, because Claude Fable 5.1 can't read those blocks. The Claude API drops them without returning an error.